**I'm new to OAuth and getting signed JWTs from an identity provider looks like a lot. Does Claude Platform OAuth let me use a plain secret?**

Yes, if your app is a confidential client. Claude Platform OAuth (beta) lets such a client authenticate with a client secret as an alternative to a client assertion, the JWT issued by an identity provider. Put `client_secret` in the request body and drop both `client_assertion_type` and `client_assertion`. Your `client_id` still goes in. The authentication part of the body, with placeholder values, becomes:

```json
{
  "client_id": "YOUR_CLIENT_ID",
  "client_secret": "YOUR_CLIENT_SECRET"
}
```

Keep the secret in the body: `auth.claude.com` rejects credentials in a query string and doesn't read them from an HTTP Basic `Authorization` header.